Whether the upstream can read by time determines how an MCP server skips events that are too old to replay. Kafka's `offsetsForTimes`, Slack's `oldest=` and Gmail's `after:` permit a direct seek, and servers with such reads SHOULD use it. Without one, a server MAY walk forward from `cursor`, discarding events with a `timestamp` before the floor, or, if the walk costs prohibitively much (a week-old cursor with a five-minute limit), MAY jump to now and answer `truncated: true`. These are the options in SEP-3415, the MCP Events extension (created 2026-10-05, status Final), for honoring `maxAgeMs`.